Guessing at URLs has failed an intern at a property-listing startup. He found one Claude Sonnet 5 document with "system" in its name, edited the end of the address to reach the other, and got nowhere. The two documents live on different hosts and hold different things.

The Claude Sonnet 5 system card, with the model's safety evaluations and deployment decisions, is hosted on www.anthropic.com:

https://www.anthropic.com/claude-sonnet-5-system-card

The Claude Sonnet 5 system prompt, the one the model uses on claude.ai and in the Claude apps, is in the platform.claude.com docs under `release-notes/system-prompts`:

https://platform.claude.com/docs/en/release-notes/system-prompts/claude-sonnet-5

For the onboarding notes on the startup's listing-writer tool, he records both links with a label each. A teammate asking how Claude Sonnet 5 was evaluated for safety gets the www.anthropic.com address, and one asking what prompt it uses on claude.ai gets the platform.claude.com address.